**Two of the MCP servers I connect to both offer a skill called `code-review`. I was going to key my skill table by name and let the newest one win. Is that allowed?**

It isn't. Hosts using the MCP Skills extension (`io.modelcontextprotocol/skills`) MUST prevent skills with the same name from silently replacing one another, and a table where the latest arrival overwrites the earlier entry does exactly that.

A skill's name comes from its `SKILL.md` frontmatter, so separate servers can end up offering the same one. In the extension's loading flow, a skill is selected by server and URI, and the host shows available skills together with their origins. Tracking each skill by its server and URI keeps both `code-review` skills distinct in your host.